The remote desktop bridge at a dental supply shop can grab the whole screen but has no code for enlarging one region. That never mattered under the `computer_20251124` version of Claude's computer use tool, where `enable_zoom` defaults to `false`. The developer is now planning the move to the `computer_toolset_20260801` toolset.

The default is reversed there: zoom, which lets Claude inspect a region at full resolution, is enabled unless it is switched off. An environment that doesn't implement it keeps the previous behavior through the `configs` object:

```json
{
  "type": "computer_toolset_20260801",
  "configs": {
    "zoom": { "enabled": false }
  }
}
```

Setting `enable_zoom` won't work, because the toolset rejects that field. The alternative is to implement zoom in the bridge and omit `configs` entirely, which accepts the default and lets Claude zoom. That option helps when clicks miss very small targets.